"Not in your workspace", or a list of what's missing, is what a user should see when Common Room has little or nothing on an account. Only the returned data is shown, and the briefing template is left unfilled. Anything found in Prospector (companies outside the workspace) or through web search is added under separate labels. Claude gets this sparse-data rule from the Common Room plugin's account-research skill in Anthropic's knowledge-work-plugins repository.